A filter typed into a query, such as `from:` for a sender or author or `after:` for a date, has to work across tools that each have their own native search syntax. Claude is therefore directed to honor whatever filter syntax the user supplies and to apply it in the way that suits each connected source. Anthropic states this in the notes of the search skill within the enterprise-search plugin, hosted in the anthropics/knowledge-work-plugins GitHub repository.